**Verdict response body limits in Inference hooks**

The verdict response body is the JSON that an AI security server, the HTTPS service Anthropic calls for governed requests, sends back under Inference hooks, a feature limited to Claude Enterprise organizations. Anthropic reads at most 64 KiB of it, and it must be uncompressed. Redirects are not followed, and cookies are ignored. Fields that Anthropic does not know are ignored as well, so the server may return a richer object alongside `action`, `deny_reason` and `reference_id`.